**Worked Example: An Agent's Morning with the BoldTrail Plugin for Claude**

This example follows a real estate agent who has connected Claude to a BoldTrail account through the BoldTrail plugin.

**Planning the day.** The agent asks Claude what to focus on today. The plugin can produce a short, prioritized to-do list for the day.

**Checking intent.** Next the agent asks who looks ready to buy or sell. The plugin surfaces contacts showing buying or selling intent through several signals: hot leads, new registrations, property views, questions, and requests for a showing or a valuation.

**Reading the record.** One contact has asked for a valuation. The agent finds that person by name (status, tag or owning agent would also work as search criteria) and has Claude open the full profile and timeline.

**Calling.** The agent asks Claude to start a phone call. What happens depends on the agent's call settings: BoldTrail either connects the call or returns the number.

**Following up.** After the conversation, the agent has Claude add a note, update a contact detail that had changed, book an appointment and create a task for preparation. A finished task can be marked complete the same way.

**Confirming by email.** Claude prepares an email to the contact. Texts and emails go out immediately, pending the agent's review and approval. The agent cannot set the message to send tomorrow, because scheduling texts and emails is not currently supported. Sending the same note to many contacts at once is also out, since bulk messaging is not available.